A graduate student, Idris, watches his search experiment scroll by, sees a great score after ten questions, and nearly stops the run to tell his advisor.

The retrieval evaluation in the Claude Cookbook's "Retrieval augmented generation" guide (July 2, 2024) shows why early numbers can mislead. This Python evaluation prints running averages of precision, recall and MRR (mean reciprocal rank, a measure of how high a correct chunk ranks) after every 10 items. The recorded Level 2 run, which tested summary indexing (embedding chunk summaries along with headings and text), produced these lines:

```
Processed 10/100 items. Current Avg Precision: 0.5000, Avg Recall: 0.8000, Avg MRR: 0.8500
Processed 20/100 items. Current Avg Precision: 0.4000, Avg Recall: 0.6750, Avg MRR: 0.6667
Processed 100/100 items. Current Avg Precision: 0.4533, Avg Recall: 0.7142, Avg MRR: 0.7733
```

MRR went from 0.85 to 0.67 within ten more questions, then finished at 0.77. Idris should report the averages from the full 100 items.